The Send plugin for Claude publishes HTML created in Claude as a sharable link. According to its Claude marketplace listing, Send also offers password protection and analytics. The same listing states that the plugin can be used with four other services, namely Notion, Dropbox, Figma and Drive.